After adding sign-up from its Claude connector, a comic-shop pull-list app broke its own website login. Readers who clicked the site's Claude button landed on an error page, because the callback handler looked only for pending connector requests and rejected everything else.

The rule in signing in with Claude (a beta service) is narrower than that handler. When the browser returns from `auth.claude.com`, the returned `state` can belong to either of two things: a saved Claude request, meaning the authorization request that Claude sent when someone added the connector, or a flow that your own product started. It counts as unmatched only when it fits neither.

The handler should therefore check both places. If both lookups fail, or if the callback's `iss` is missing or wrong, it redirects to an error page on the app's own site, not to Claude's `redirect_uri`.